**Porting guide: retiring `budgetTokens` from an inherited PHP script**

Scripts written with the Anthropic PHP SDK for earlier Claude models often contain a fixed thinking budget:

```php
thinking: ['type' => 'enabled', 'budgetTokens' => 4000],
```

Whether the line can stay depends on the target model.

**Staying on a model older than Claude 4.6.** Keep it, because the budgeted mode is the one those models use. Check the number against two limits: 1024 is the minimum, and the budget must be less than the request's `maxTokens`. A budget of 4000 fits with `maxTokens: 16000` and does not fit with `maxTokens: 4000`.

**Moving to Opus 4.6 or Sonnet 4.6.** The budgeted mode is deprecated on both, so replace it now.

**Moving to Opus 4.7+, Sonnet 5+, or Fable / Mythos 5/5.1/5.2.** The mode has been removed, and a request that sends it gets a 400.

In the last two cases the replacement is adaptive thinking, recommended for Claude 4.6+ models. The script stops naming a token count, and Claude determines dynamically when to think and for how long:

```php
$message = $client->messages->create(
    model: 'claude-opus-5-6',
    maxTokens: 16000,
    thinking: ['type' => 'adaptive', 'display' => 'summarized'],
    messages: [['role' => 'user', 'content' => 'Solve: 27 * 453']],
);
```

While the file is open, search it for code written for Claude Opus 5, since two assumptions from that model fail on Opus 5.5 and Opus 5.6. A request that relied on the default effort in `outputConfig:` ran at `high` on Opus 5 and runs at `medium` on the newer two. A branch that sends `thinking: ['type' => 'disabled']` was refused by Opus 5 only at `xhigh` and `max`. Opus 5.5 and 5.6 refuse it with a 400 at any effort.